Naming the Claude API audience `https://api.anthropic.com` in Microsoft Entra ID looks natural, but in most tenants it cannot be registered. The reason is that Entra limits identifier URIs with the `https://` scheme to domains the tenant itself has verified. When you create the audience app registration for Claude API federation, build the URI from the registration's own client ID instead. The format that Entra accepts in every tenant is `api://<APP_ID>`.